**Experienced with other admin APIs here. Are the dates on a Claude RBAC group Unix epoch integers, and what do `name` and `source_type` look like in practice?**

The dates are strings, not integers. In the example response of the Claude API's Get RBAC Group endpoint, `created_at` and `updated_at` are both timestamp strings with the value `"2024-10-30T23:58:27.427722Z"`. The same sample group has the `name` `"Engineering"` and the `source_type` `"direct"`:

```json
{
  "name": "Engineering",
  "source_type": "direct",
  "created_at": "2024-10-30T23:58:27.427722Z",
  "updated_at": "2024-10-30T23:58:27.427722Z"
}
```

This is an excerpt; the full example also has `id`, `role_ids` and `type`. You get the object from `GET /v1/organizations/rbac_groups/{rbac_group_id}`, which is restricted to Claude Enterprise organizations.